The developer of a gardening advice chatbot notices something odd in her bills. Once Claude has looked something up online, every later message in that conversation shows a higher input count, even when the user only types "thanks, and what about tomatoes?"

This is how the web search tool on the Claude API is billed. Search results are counted as input tokens, and the counting happens in two places. It applies within a single turn while Claude continues to run more searches, and it applies again in later turns of the conversation.

Her cost model had allowed only for the search fee of $10 USD per 1,000 searches. To match the bill, she should also treat the results as input tokens at her model's standard rate, both during a multi-search turn and in the follow-up turns.